"Model deprecations" is the Claude Platform documentation page that lists the lifecycle status and retirement commitments for every Claude model. It is located at https://platform.claude.com/docs/en/about-claude/model-deprecations. Claude Mythos 5 shows what these two kinds of information look like: its status is Active (verification required), and its retirement is set for not sooner than June 9, 2027.